A museum's audio-guide script writer runs on an Azure virtual machine and calls Claude. One afternoon, a colleague's unrelated ticketing experiment in the same Microsoft Entra tenant also obtains a Claude access token, though nobody granted it anything.

The script writer authenticates through Workload Identity Federation, where a federation rule lists the claims that an Entra token must carry before Anthropic exchanges it for an access token. This rule checked only `audience` and `tid` (the tenant ID). Every identity in the tenant can request a token for the registered audience, so those two values describe the whole tenant. A rule with no `oid` (or `azp`/`appid`) match authorizes every managed identity and service principal there.

Adding the script writer's full object ID closes the gap:

```json
"match": {
  "audience": "<APP_ID>",
  "claims": { "oid": "<OBJECT_ID>", "tid": "<TENANT_ID>" }
}
```

Here `<APP_ID>` is the audience app registration's client ID, as v2.0 tokens carry it.